Even when a user has not asked about meetings, their work may name a specific person, company, account or project. For that situation, the Claude marketplace listing for Meeting Memory by Grain describes a component that gives the user a notice based on Grain meeting history. The name of this component is heads-up.